A developer at a freight brokerage runs a Claude agent that clicks through carrier portals for hours. The conversation keeps growing, and she wants it condensed automatically in a way that keeps the dispatcher's original instructions intact.

Server-side compaction, a beta feature of the Claude API, covers this. The API summarizes the conversation on its own once input tokens exceed a trigger threshold. To control what the summary contains, she passes her own summarization prompt as the `instructions` parameter inside `context_management`:

```python
context_management={
    "edits": [
        {
            "type": "compact_20260112",
            "trigger": {"type": "input_tokens", "value": 150_000},
            "instructions": COMPACT_PROMPT,
        }
    ]
},
```

Here `COMPACT_PROMPT` is a string holding her prompt. Anthropic's May 13, 2026 guidance on computer use notes that `instructions` completely replaces the default summarization prompt, so the model follows the sections she writes, and her prompt must ask for everything the agent needs in order to continue.